Two parts of a Claude Enterprise MCP tunnel deployment have options of their own. One is the proxy, which reaches the MCP servers behind the tunnel and has settings. The other is the Helm chart for Kubernetes installs, which takes values. An engineer looking for either a proxy setting or a chart value finds both under the same reference topic, Configuration. Forward proxy settings are listed with the tunnel's network requirements, together with hostnames and ports.